Answer the calls before you define an outcome. That is the order to follow when a Claude Managed Agents session with async tools (beta, header `managed-agents-2026-04-01`) is at `requires_action`. Suppose an application sends a follow-up message and a new outcome together in that state. The API returns a 400, since the request combines `user.message` with `user.define_outcome`.